`User.Read.All` and the four OneNote scopes, `Notes.Read`, `Notes.Read.All`, `Notes.ReadWrite`, and `Notes.ReadWrite.All`, carry a version requirement in the local Microsoft 365 connector: Claude Desktop 19.9903.0 or later. On an earlier version, listing any of them causes the app to reject the connector's whole `managedMcpServers` entry. For that reason, administrators should add these scopes to the `scope` field once every device has updated.